**`/memory` and "remember": adding rules mid-session in Claude Code**

Opening `/memory` and asking Claude to "remember" a rule are the two ways to add an instruction partway through a Claude Code session. With `/memory`, the developer edits `CLAUDE.md`, the markdown file that holds project memory, directly. With a "remember" request, Claude appends the rule to the right `CLAUDE.md` on the developer's behalf:

```
Remember: do not edit generated/
```

Either route works without ending the current session.